`voyage-4-large`, `voyage-4`, `voyage-4-lite`, and `voyage-code-4` share the same size specifications. Each of these Voyage AI text embedding models has a context length of 32,000 tokens. Each also supports four embedding dimensions, meaning the number of values in an output vector: 256, 512, 1024, and 2048. The default among these is 1024.